**If the Zoom plugin's Video SDK skill doesn't answer my question, I figure the next stops are Zoom's developer docs and devforum.zoom.us. Is that where it sends people?**

Yes, those are the two resources it names. The `build-zoom-video-sdk-app` skill, part of the Zoom plugin for Claude in the anthropics/knowledge-work-plugins repository, gives https://developers.zoom.us/docs/video-sdk/ as the official documentation for Zoom Video SDK, the Zoom product for building custom video sessions. It gives https://devforum.zoom.us/ as the Zoom developer forum. The skill also carries its own files on related ground: `references/troubleshooting.md` for common issues and solutions, and `references/forum-top-questions.md` for common forum question patterns.